A virtual assistant manages online shops for several small clients. One of them sells mugs on Etsy and has asked her to look at a Claude add-on for listing text. Before recommending it, she wants to know what it contains and what outside service it links to.

The add-on is Print on Demand Listings for Etsy, a plugin in the Claude marketplace. It includes one connector, Makebox, which connects to `mcp.makebox.ai`. It also includes five skills, each built for one kind of job:

- `check-design-rights` checks a design or quote before it is listed.
- `check-pod-products` reviews the text of Printify products.
- `find-pod-keywords` finds Etsy keywords and tags.
- `write-many-pod-listings` writes text for up to 20 Printify products.
- `write-pod-listing` writes text for one product.

In these names, "pod" stands for print on demand.